Gareth looks after automation at a bank's tooling team. One bot opens dependency updates, and an agent works under an ordinary user account called `acme-ci`. He wants to know whether either can satisfy a review requirement.

Claude Approvals treats them differently. A bot author counts without approving only in a `seats` set that includes it, on a pull request that it opened and whose latest commit it pushed. A machine user, meaning an agent under a user account other than `claude`, can count as a person does. It can even be the one person needed for a protected file, such as the policy file or `CODEOWNERS`.

To prevent that, Gareth takes the login out of the set. For protected files, the set goes in a rule whose `paths` name them, marked `nested: inherit`.

```yaml
  - purpose: "A change in a .claude folder takes two people."
    paths: ["**/.claude/**"]
    nested: inherit
    verdict: { claude: comments, seats: [{ count: 2, from: [humans, "!acme-ci"] }] }
```